A platform engineer at a travel-booking company is preparing to connect a reservations MCP server to Claude. His checklist has a line for the service account's identifier, and he has paused the rollout while waiting for a colleague to find it.

He can proceed without it. For MCP tunnels on Claude Platform (research preview), the setup component, meaning the `setup` binary in the `mcp-proxy` image, authenticates through Workload Identity Federation. It derives the service account from the federation rule, so `setup init` does not require `ANTHROPIC_SERVICE_ACCOUNT_ID` to be set separately.

What he does need is `ANTHROPIC_FEDERATION_RULE_ID`, which identifies that rule, along with `ANTHROPIC_ORGANIZATION_ID` and exactly one of `ANTHROPIC_IDENTITY_TOKEN_FILE` or `ANTHROPIC_IDENTITY_TOKEN`. The command also reads `ANTHROPIC_WORKSPACE_ID`, which is optional.